**True or false: six claims about linking a customer**

Test yourself on Linked billing, the Claude Platform OAuth beta feature in which a customer approves your app and their Claude organization pays for Claude API requests. A user profile is the record in your organization that stands for that customer.

**"Sending the same `reference_id` again returns the existing profile."** False. Every create request makes a new profile. Create one profile for each Claude organization that will link, with a name and your customer ID as `reference_id` in `external_user_details`, and save its ID. A profile you already have can be linked without creating another, unless it's archived.

**"Some organizations need `"access_type": "passthrough"` on their profiles."** True. It applies when Anthropic has limited your organization to billing customers, and without it the profile can't be billed. Include it at creation, or update `access_type` on an existing profile.

**"You must design the link button yourself."** False. The "Link your Claude organization" button has HTML, colors and a logo ready to copy. Put it where customers manage billing or integrations.

**"Your back end picks the organization that pays."** False. The customer selects it on the approval page, from the organizations of the signed-in Claude account. Until your app is live, that person also sets a spend cap for the app.

**"Linking is finished when the customer approves."** False. The browser, your back end and `auth.claude.com` all take part, and the back end acts last. It checks `state` and `iss`, exchanges the code with `auth.claude.com`, and stores the connection ID and OAuth tokens.

**"Adding `offline_access` for a linked customer keeps the same connection."** False. A new connection is made, and it replaces the earlier one.